Running a Zoom Video SDK bot with no display is much better supported on Linux than on Windows or Mac: Linux with Docker is rated excellent and Windows/Mac limited. Linux brings conditions that the other platforms do not. Audio there needs PulseAudio, where Windows and Mac have native audio, and headless operation needs virtual devices such as a virtual camera or mic, which are optional on Windows/Mac. This comparison is drawn by the Zoom plugin's `video-sdk/linux` skill in anthropics/knowledge-work-plugins.